Claude Sonnet 4.5, Claude Opus 4.1, Claude Opus 4 and Claude Sonnet 4, on platforms that still serve them, share a default with Claude Haiku 4.5: they retain thinking blocks (the model's recorded reasoning) only for the turn in progress. A user message carrying a tool result continues that turn and leaves the blocks in place. Once a user message arrives that isn't a tool result, these five models strip the earlier thinking blocks from the context.